Amara leads two product teams, each with its own workspace in the company's Claude organization. To learn where those teams' telemetry goes, she downloads every export target and filters the list by hand.

The Claude API can do that filtering for her. List Telemetry Destinations (`GET /v1/organizations/telemetry_destinations`) has an optional query parameter, `workspace_ids[]`, that accepts workspace IDs of the form `wrkspc_...`. The response then includes only destinations that cover at least one of those workspaces, so a destination covering just one of her two teams still appears. A request may carry at most 100 IDs.

```bash
curl -G https://api.anthropic.com/v1/organizations/telemetry_destinations \
    --data-urlencode "workspace_ids[]=$WORKSPACE_A" \
    --data-urlencode "workspace_ids[]=$WORKSPACE_B" \
    -H 'anthropic-version: 2026-10-21' \
    -H "Authorization: Bearer $ANTHROPIC_API_KEY"
```

Here `$WORKSPACE_A` and `$WORKSPACE_B` hold her teams' `wrkspc_...` IDs.